**Through Claude or on brek.com: where each step of a Brek hotel booking happens**

The Claude marketplace on claude.com lists a hotel plugin called Brek - Hotel Wholesale Booking. Brek's listing divides the work of booking a hotel between the plugin, which a user adds to Claude, and Brek's website, brek.com.

| Step | Where it happens |
|---|---|
| Searching hotels | With the plugin in Claude |
| Comparing public and private wholesale rates | With the plugin in Claude |
| Getting exact private prices | On brek.com |
| Signing in | On brek.com |
| Paying | On brek.com |
| Booking | On brek.com |

The plugin's tools, the named functions that it makes available to Claude, reflect this split. There are three: `get_accommodation_details`, `get_accommodation_offers` and `search_accommodations`. One name begins with "search" and two begin with "get". None of the three is named for signing in, paying or reserving a room.

Private rates appear on both sides of the table. According to Brek, the plugin lets users compare private wholesale rates with public ones, while the exact private prices belong to the steps handled on the website. The listing's wording is: "Exact private prices, sign-in, payment, and booking are completed securely on brek.com."

Two descriptions in the listing are Brek's own claims about its service. One is that the steps on brek.com are completed securely. The other is that users book on Brek "with transparent markups", a markup being the amount added on top of a base price.